# `anthropic.tool_use` compared with `anthropic.custom_tool_use`

`anthropic.tool_use` and `anthropic.custom_tool_use` both mark tool activity in Claude API OpenTelemetry traces, but they differ in who ran the tool. The first, as in `anthropic.tool_use web_search`, covers a tool that the API runs: a server tool such as web search or an MCP connector tool. It sits under the request's API server span. The second, as in `anthropic.custom_tool_use get_weather`, is an Anthropic SDK span for a tool run by the Messages tool runner, the SDK helper that executes your tools. Its parent is `anthropic.messages.tool_runner`, and it falls between two requests.